**Claude Code rejected a zipped plugin with "Plugin archive integrity check failed". What went wrong, and did it leave a partial install behind?**

Nothing was left behind: Claude Code refuses the install, prints `The archive was not installed.`, and the plugin cache stays unchanged. The plugin's entry in its marketplace (the plugin catalog) uses an `archive` source with a `sha256` pin, and the digest of the file that was downloaded differs from that pinned value. The message shows both the expected digest and the one it got.

Three things can cause the mismatch:

* The file at the URL was changed after the author computed the pin.
* The author put the wrong digest in the marketplace entry.
* The URL serves a different file from the one the author pinned.